The signatory checklist produced by the `/written-consent` skill (corporate-legal plugin, Anthropic's claude-for-legal repository) lists the required signatories for unanimous consent. The names are pulled from the board composition in `~/.claude/plugins/config/claude-for-legal/corporate-legal/CLAUDE.md`. It also records conflict disclosures: either none, or a director with a disclosed interest, which prompts confirmation of whether recusal or disclosure is appropriate. A last line gives the state-law notice rule, either confirmed or marked to confirm.

```
Conflict disclosures:
[None / [Director Name] has a disclosed interest — confirm whether recusal or disclosure is appropriate]

State law notice: [confirmed-rule-for-state-of-incorporation / confirm]
```